To keep Claude's saved notes focused on one subject, state that subject in the prompt. An agent that answers customer service tickets, for instance, could be told: "Only write down information relevant to customer service tickets in your memory system." That follows the pattern "Only write down information relevant to <topic> in your memory system." Prompt guidance of this kind is how a developer steers what gets written through the Claude API memory tool.